**`prefix_mismatch_behavior` left unset**

`thinking.block_binding.prefix_mismatch_behavior` controls how the Claude API treats a thinking block that fails the prefix check, meaning that the content before it changed. Leave it unset and, on some models, the failing block is read unchanged and billed. With the `thinking-binding-controls-2026-08-01` beta header, the response notes this in `input_transformations` as type `thinking_mismatch_allowed`, reason `prefix_binding_mismatch`. No other situation produces that entry type. Treat it the way you treat `thinking_dropped` with the same reason: your code changed something, and the fix is yours.